The mixed-TTL charge on the Claude API covers requests that combine 1-hour and 5-minute prompt cache lifetimes. It has three parts:

- Cache read tokens for `A`, the token count at the last cache hit (0 with no hits).
- 1-hour cache write tokens for `B - A`, where `B` is the count at the last 1-hour `cache_control` block after `A`, or `A` if none exists.
- 5-minute cache write tokens for `C - B`, where `C` is the count at the last `cache_control` block.

A `B` or `C` larger than `A` is necessarily a cache miss.